**Long remote tasks that survive an interruption**

Tomás runs overnight refactoring jobs on a build server from his Linux workstation. He has a habit of staying near the desk in case the coding agent on the server dies halfway through.

On a third-party (3P) deployment of Claude Desktop, SSH sessions cover this. Claude Desktop v2.42304.0 (2026-10-15) added two things for 3P deployments:

- In the macOS and Linux apps, support for SSH sessions carrying on across an app restart.
- On every platform, automatic recovery when Claude Code on the host is lost mid-task while the app is running. The app restarts Claude Code and continues the task, even with nobody at the computer.

Tomás needs to leave Claude Desktop running for the automatic recovery to apply. A colleague on Windows gets that recovery too, but the restart support was added only for macOS and Linux.